# Decision Guide: Why Do My DestVI Results Look Wrong?

This guide applies to deconvolution with DestVI, the scvi-tools method that uses an annotated single-cell reference to estimate cell type proportions at each spot, or measured location, of a spatial transcriptomics sample. The diagnoses are those given in the spatial deconvolution file of the scvi-tools skill in Anthropic's bio-research plugin (anthropics/knowledge-work-plugins on GitHub).

**Question 1: Do the reference and the spatial data share only a few genes?**
If so, the file's explanation is different gene naming. One dataset may label genes with Ensembl IDs while the other uses gene symbols. Convert the names from one scheme to the other. DestVI requires gene overlap between the two datasets.

**Question 2: Has every spot come out as the same cell type?**
The file's pipeline labels each spot with the type that has the highest estimated proportion, reading from columns named `prop_` plus the cell type:

```python
prop_cols = [f'prop_{ct}' for ct in cell_types]
adata_spatial.obs['dominant_type'] = adata_spatial.obs[prop_cols].idxmax(axis=1)
adata_spatial.obs['dominant_type'] = adata_spatial.obs['dominant_type'].str.replace('prop_', '')
```

For the case in which all spots are the same type, the troubleshooting entry names over-smoothing as the cause. Adjust the model parameters, and check how diverse the single-cell reference is.

**Question 3: Is the deconvolution poor?**
The cause listed for poor deconvolution is a reference that doesn't match the spatial sample. Switch to a tissue-matched reference.

**Summary of what to change**

| Symptom | Stated cause | Action |
|---|---|---|
| Small gene overlap | Different gene naming | Convert between Ensembl IDs and symbols |
| One type at all spots | Over-smoothing | Adjust model parameters and check reference diversity |
| Poor deconvolution | Reference doesn't match | Use a tissue-matched reference |